Arjun's infrastructure team keeps cloud keys, SSH keys and a GitHub token on their laptops. Some of them unset the token by hand before starting Claude Code so that Claude's shell commands can't pick it up.

Bash sandboxing, which confines those commands, has a `sandbox.credentials` setting that an administrator can put in managed settings:

```json
{
  "sandbox": {
    "enabled": true,
    "credentials": {
      "files": [
        { "path": "~/.aws/credentials", "mode": "deny" },
        { "path": "~/.ssh", "mode": "deny" }
      ],
      "envVars": [{ "name": "GITHUB_TOKEN", "mode": "deny" }]
    }
  }
}
```

The sandbox blocks reads of the paths denied under `files`. Claude Code removes the variables denied under `envVars` from the environment it starts sandboxed commands with. Arjun substitutes his team's own paths and variable names.

Denying `~/.ssh` has a side effect: git over SSH can fail in sandboxed commands, which matters if his team reaches its repositories that way.